The portfolio skill belongs to the ip-legal plugin, also called IP Counsel, in Anthropic's claude-for-legal GitHub repository. It tracks an intellectual property portfolio: registrations, renewals, maintenance fees and use declarations. Users turn to it to check what is renewing, to add or update an asset, to record a maintenance filing, or to audit the register of assets for gaps, lapses and use-in-commerce questions. Work from prosecution and clearance is handed off to it.